An event producer asks her web developer for a Zoom app that shows a planning dashboard when opened outside a call and a slimmer live panel during a webinar. The developer needs the app to work out where in Zoom it has been opened.

In the Zoom Apps SDK (`@zoom/appssdk`), `zoomSdk.getRunningContext()` answers this. It is one of the Context APIs and returns an object with a single field, `context`. The API reference in the Zoom plugin for Claude shows it like this:

```javascript
const { context } = await zoomSdk.getRunningContext();
// 'inMeeting' | 'inMainClient' | 'inWebinar' | 'inImmersive' | ...
```

The developer shows the dashboard when `context` is `'inMainClient'` and the live panel when it is `'inWebinar'`. The four named values are not the complete set, since the list ends with an ellipsis, so the code should allow for others.